# Text to SQL with Claude: the task and its uses

Text to SQL is a natural language processing task. Its input is a question in ordinary human-readable text, and its output is a structured SQL query. A person who would otherwise write a `SELECT` statement can type a request in plain language and work with the database that way.

The Claude Cookbook treats this task in "Text to SQL with Claude", a guide by Mahesh Murag published on September 23, 2024, whose Python code uses the model `claude-sonnet-5-5`. The guide bases Claude's fit for the task on three abilities: understanding context, interpreting complex queries, and generating accurate SQL statements. It converts natural language to SQL with RAG (Retrieval Augmented Generation), chain-of-thought prompting and self-improvement techniques.

Four benefits explain why the task is worth automating:

- **Accessibility.** Non-technical users can query a database without knowing SQL syntax, which makes data easier to reach within an organization.
- **Efficiency.** Data analysts and data scientists can prototype queries quickly by describing them in natural language.
- **Integration.** Applications and chatbots can offer a more intuitive interface for database interactions.
- **Complex query generation.** A large language model (LLM) can produce SQL with multiple joins, subqueries and aggregations, which can be time-consuming for a person to write.

The first two benefits serve different audiences. Accessibility helps people who cannot write SQL at all, while efficiency helps data specialists reach a first draft of a query sooner. Integration concerns where the capability appears in a product, and complex query generation concerns how demanding the SQL itself is.